**Q: How was streamed sampling supposed to work in MCP? New method?**

Possibly. SEP-1577 (Sampling With Tools, created 2025-09-30) sketched one way to stream sampling, the Model Context Protocol feature where a server requests a model completion from the client. The idea was to use notifications that carry a payload, and possibly to create a new method named `sampling/createMessageStreamed`.

Either piece should be orthogonal to the tool-calling changes in the SEP, but results would need delta types, similar to those in the streaming APIs of inference services such as the Claude API and the OpenAI API. This was a suggested follow-up and not part of SEP-1577, so the SEP gives no grounds for expecting a client to implement `sampling/createMessageStreamed`. The current MCP specification is authoritative on which methods exist.